`BetaGoogleManagedDataControls` is a beta object in the Claude API that holds one user profile's encryption key settings and storage bucket settings for Claude on Google Cloud's Agent Platform. Each user profile has exactly one of these objects. Callers can read it and update it, but they cannot create it or delete it. It is the object returned by the Update Google-Managed Data Controls endpoint, and its keys and buckets are set for each region.